**Git Bash and PowerShell as the status line shell on Windows**

Git Bash is the shell that Claude Code uses for status line commands on Windows whenever it is installed. The status line is the customizable bar at the bottom of Claude Code, filled with whatever the command in the `statusLine` setting prints. PowerShell takes over the job on a Windows machine that has no Git Bash. The presence or absence of Git Bash therefore decides which shell interprets the `command` string.